The model fallback notice and the autocompact-thrashing error are two messages in Claude Code, Anthropic's agentic coding tool, and both were improved in version 2.1.286. Each now says when a fallback dropped the context window from 1M to 200K tokens, so the reduction is stated in the message itself.